Amazon Bedrock is the one provider on which the Claude Code CLI cannot search the web at all. Google Cloud (Google managed) allows it depending on the model, starting from Opus 4, Sonnet 4, and Haiku 4.5. The other five options (Microsoft Foundry, Google Cloud (Anthropic managed), Claude Platform on AWS, the Anthropic Console, and a Claude subscription) all offer the web search feature.